**Our forward proxy intercepts TLS and sometimes rewrites headers. If we exempt the tunnel client from inspection, are there still header rules for a Claude Enterprise MCP tunnel?**

There are. With a TLS-intercepting forward proxy you choose between exempting the tunnel client and inspecting all connections, and two header settings apply under either choice. First, the proxy must pass the `anthropic-beta` header unchanged in the requests that the setup component (`setup`) sends to `api.anthropic.com`. Second, the `Authorization` header must stay out of the forward proxy's logs. Exempting the tunnel client covers `elm.relay.anthropic.com` and `maple.relay.anthropic.com`, so it doesn't remove these requirements. Give your network team both settings together with the ones specific to the option you picked.